**Treating an uncertain offering as promptable**

Promptable, the class for Claude offerings with open-ended instructions and open-ended output, is the default whenever the classification is unclear. Contact your Anthropic account team before you go live and describe three things: what end customers (your own customers) can enter, what they see, and how you enforce the limit. Keep treating the offering as promptable until the account team gives you an answer on whether it qualifies as non-promptable.